A shift in Microsoft Clarity's aggregate behavior trends does not always mean the UX changed; it may plausibly reflect a break in consent, masking, tracking or retention. Judging whether such a discontinuity is the plausible explanation, and prescribing measurement that preserves privacy, is the listed role of clarity-consent-coverage-discontinuity, a skill in the Clarity Insights Skills - Automations.app plugin on the Claude marketplace.